**A teammate says deleting a Claude Managed Agents session leaves all files alone, since files live in the Files API. True?**

Only partly. Files you uploaded through the Files API survive a session delete. Files the session itself produced do not: they are scoped to that session and are permanently deleted with its filesystem. If you uploaded a spreadsheet and the agent wrote a summary report from it, the spreadsheet stays and the report is lost unless you download it first.

Memory stores, vaults, skills, environments, and agents are independent resources, so deletion doesn't touch them. One timing detail applies in Claude Managed Agents (beta): a file written at the end of the last turn can take a few seconds after `idle` to be listed, so verify before you delete.